**Q: Can I use a SessionEnd hook in Claude Code to stop people quitting until they've committed, and show them a warning?**

That won't work. `SessionEnd` is the hook event that fires as a Claude Code session ends, and it comes with no decision control, so nothing it returns can keep the session alive. Displaying a warning through JSON output fails too, because Claude Code throws away the JSON output fields of `SessionEnd` hooks, `systemMessage` included. What the event is good for is side work at the end of a session: cleaning up, recording session statistics, or saving session state. Keep that work short or give it more time, since the default timeout for these hooks is 1.5 seconds.